**Update Bundle Plugins removes what you omit**

Update Bundle Plugins, part of the beta Claude Tag API for Claude Enterprise organizations, removes each plugin missing from the list you send, and a removed plugin can't always be added back. If you keep your own copy, read the current list and merge in plugins added since your last request. The list can change when a person edits it in claude.ai, which read-only mode doesn't prevent. It can also change when a person connects a credential, because for some services claude.ai then adds Anthropic's plugin for that service.